**Q: What does the AMD Skills plugin cover?**

According to its Claude marketplace listing, AMD Skills, the plugin that bundles AMD's verified Agent Skills, handles four kinds of task:

1. It routes image and audio through local AI on Ryzen AI.
2. It serves large language models (LLMs) on AMD Instinct GPUs with vLLM.
3. It optimizes inference throughput with Hyperloom.
4. It analyzes GPU kernel and PyTorch trace performance.

Two of these tasks are tied to a named AMD hardware line. Ryzen AI is where the image and audio work runs locally, and Instinct GPUs are where LLM serving happens. The remaining two tasks concern performance, with one improving inference throughput and the other examining how GPU kernels and PyTorch traces perform.